# Where each value comes from in a Claude Enterprise MCP tunnel setup

An engineer deploying an MCP tunnel with Docker Compose fills in values from two places: an Owner working in claude.ai, and Anthropic's MCP tunnel releases page.

| Value | Shape | Origin |
| --- | --- | --- |
| Tunnel ID | starts with `tnl_` | Owner, tunnel's page |
| Domain | like `abc123.tunnel.anthropic.com` | Owner, tunnel's page |
| Connect token | secret | Owner, through the secrets manager |
| Setup token | secret; skipped with your own certificates | Owner, through the secrets manager |
| Chart version | version | releases page |
| Three digests | start with `sha256:` | releases page |

The Owner's values exist once the tunnel is created at **Organization settings > Tunnels**, under a name that is permanent.

Each digest completes one reference under `us-docker.pkg.dev/anthropic-public-registry`: `charts/tunnel@<chart-digest>` for the Helm chart, `images/tunnel-gateway@<gateway-digest>` for the proxy, and `images/tunnel-client@<client-digest>`. The registry is the wrong place to read them, since an older signed release would verify just as well.

All three references are checked with cosign 3 or later before every install or upgrade, because Docker, Helm and Argo CD leave signatures unchecked. Each one goes through `cosign verify` (signature) and `cosign verify-attestation --type slsaprovenance1` (provenance), and both commands take these flags:

```bash
--certificate-identity-regexp '^https://github\.com/anthropics/(mcp-gateway|tunnel)/\.github/workflows/publish\.yml@refs/heads/main$'
--certificate-oidc-issuer https://token.actions.githubusercontent.com
```

Should the signing identity change, the releases page supplies the replacement for the first flag. Anthropic's verification script echoes `Verified $REF` after an artifact passes both commands and exits when one fails. A run that prints fewer than three such lines means the release must not be deployed.